An administrator who puts a model ID such as `claude-opus-5` only in the `available_models` key of the add-in's manifest or bootstrap response won't see it in the Claude for Outlook model menu when the connection is an `anthropic`-format LLM gateway (`gateway_api_format: anthropic`). To get the model into the menu, the IT team adds it to the gateway under an ID that Outlook accepts and makes sure that users' tokens receive that ID in the response to `GET /v1/models`.